**I have a RAG app on the Claude API. Can Claude point back to my own documents the way it does with web search?**

Yes. The Claude API has a content block type for this, `search_result`. You wrap each retrieved passage in a block with `"type": "search_result"`, give it a source and a title, and enable citations. Claude then cites your content in the same manner as it cites web search results, and each citation includes the source and title that you supplied. The feature is aimed at RAG (Retrieval-Augmented Generation) applications, where you retrieve documents yourself and need Claude's answers attributed to them.